**Request options missing from a restarted thread**

A developer rebuilds a Claude API message thread (beta) to give it a new system prompt and finds that the request options didn't come along. That is expected in every SDK except Ruby, and the fix is to pass them again. The rebuild does carry the helper's fields and the entire conversation. Its input is `thread.params` (`thread.Params` in C# and Go, `thread.params()` in Java, `$thread->params()` in PHP), handed to the method that creates a helper.